`event: ping` marks a ping event in a Claude Messages API response that is streamed as server-sent events (SSE) with `"stream": true`. Its JSON data repeats the type and holds nothing else:

```sse
event: ping
data: {"type": "ping"}
```

A stream might include any number of these events, and they can be dispersed throughout the response. One can land, for example, between a `content_block_start` event and the first `content_block_delta` of that block.